**`addSection` and `sectionTitle` in pptxgenjs**

`pres.addSection({ title })` declares a section of a deck, and the pptx skill in Anthropic's `anthropics/skills` repository says to call it just before that section's first slide. Every `addSlide` call then passes `sectionTitle`.

```js
pres.addSection({ title })
pres.addSlide({ masterName, sectionTitle })
```

A slide added without `sectionTitle` lands in a stray "Default-N" section. The same happens to a table's auto-paged continuation slides when all sections are declared up front.